**Referring to a memory whose path can change**

The path of a memory, a text document in a Claude API memory store (beta), can change over time, so a value like `/preferences/formatting.md` is not a permanent handle. Retrieving, updating and deleting a memory therefore use a different value, one that survives a path change unaltered. That value is the memory's ID, which List Memories reports in the `id` field, for example `mem_011CZkZ9X2dpNyB6YbtxvB6e`.